The PrivCo Data plugin for Claude contains 17 MCP (Model Context Protocol) tools for PrivCo private-company intelligence. According to its Claude marketplace listing, the tools handle four kinds of search: for companies, for people, for funding and for deals. Beyond search, the same set of 17 tools also covers three other areas, which are profiles, financials and contacts.